**Reducing the data Anthropic gets from a Claude Code proxy you run yourself**

An administrator who routes Claude Code sessions through the organization's own proxy may want Anthropic to receive less from it. Some data does go to Anthropic from the self-hosted Agent Proxy, the public beta proxy that serves the runners of a self-hosted environment. Understanding that traffic means looking at the data flow, request checks, API calls, and GitHub traffic. To narrow what arrives at Anthropic, the administrator has three features to work with: secret references, request hooks, and redaction.